**The 17 tools of the PicPay plugin, grouped by name**

A tool list can be sorted by the words its identifiers begin with. The PicPay plugin on the Claude marketplace lists 17 tools, and sorting them this way gives three families that share a prefix and a remainder of five tools on separate subjects.

The largest family begins with `cards` and has five members. One names cards themselves, and four name card invoices:

```
cards_list
cards_invoices_list
cards_invoice_get
cards_invoice_summary_get
cards_invoice_transactions_list
```

Four tools begin with `open_finance`, the Open Finance group:

```
open_finance_connected_accounts_list
open_finance_prepaid_transactions_list
open_finance_credit_card_transactions_list
open_finance_prepaid_balance_get
```

Three begin with `pix`, the Pix group, and their names refer to contacts, keys and limits:

```
pix_contacts_list
pix_keys_list
pix_limits_get
```

The remaining five each stand alone. In order, their names point to account balance, statements, bill slips, investments and piggy banks:

```
balance_account_get
statements_list
bills_slips_list
investments_list
piggy_list
```

Adding the groups confirms the count: five card tools, four Open Finance tools, three Pix tools and five others make 17.

The endings show a second pattern. Every identifier in the PicPay list finishes in either `_list` or `_get`. Twelve use `_list`. The five that use `_get` are `balance_account_get`, `cards_invoice_get`, `cards_invoice_summary_get`, `pix_limits_get` and `open_finance_prepaid_balance_get`.